The regular code scans on a payments repository have stopped arriving, and the team lead suspects that somebody altered or removed the timetable. Two activity types in the Compliance API feed cover recurring Claude Code Security schedules, and she can request both:

```
GET /v1/compliance/activities?activity_types[]=claude_code_security_scan_schedule_updated&activity_types[]=claude_code_security_scan_schedule_deleted
```

`claude_code_security_scan_schedule_updated` is recorded when a recurring scan schedule was set or replaced for a project. It carries `cadence`, a string, and `scan_project_id`. The same type covers both a first-time schedule and a replacement.

`claude_code_security_scan_schedule_deleted` is recorded when a project's recurring schedule was deleted. It carries `scan_project_id` but no `cadence`.

Both include `actor`, so she can match her project's ID and see who made the change. The `activity_types[]` filter cannot be combined with `exclude_activity_types[]`.